**Telling Claude what arguments a client tool takes**

To fix the shape of the arguments that Claude will pass to a tool your application runs, write a JSON schema following draft 2020-12. The model's `tool_use` content blocks carry an `input` object of that shape. In the `tools` array accepted by the Claude API's beta `POST /v1/messages/count_tokens` endpoint, this schema goes in the field called `input_schema`. Alongside it, each client tool carries a `name`. You may leave out the `description`, but Anthropic strongly recommends supplying one.